Schemas, as used in structured outputs and strict tool use on the Claude API, affect refusal fallback. A request that includes a schema can be refused by a safety classifier with no fallback attempt, meaning it isn't retried on another model. Code that sends such requests should check for `stop_reason: "refusal"` even when fallback is set up.